**Making Claude's documents and spreadsheets look more polished**

*The first files Claude made are accurate but plain. Am I stuck with that look?*

No. Claude responds to design language and quality cues, applying more sophisticated formatting, typography and visual elements when you ask. Review the first output, then request higher quality with specific design direction for each file. For a feedback analysis that produced a document and a spreadsheet, you could send:

```
Add visual polish to these files. For the document, refine with premium typography, sophisticated color schemes, and tighter formatting. For the spreadsheet, add charts to visualize trends, comparison tables, and callout boxes for key insights.
```

Naming concrete elements, such as color schemes or callout boxes, tells Claude exactly what to change.